# Worked Example: Mapping a Microsoft-Based Team onto the Operations Plugin

Suppose an operations team uses Microsoft 365 for mail, calendars and office documents, and Microsoft Teams for chat. The team wants to use the Operations plugin from Anthropic's `knowledge-work-plugins` repository, which installs with these commands:

```bash
claude plugin marketplace add anthropics/knowledge-work-plugins
claude plugin install operations@knowledge-work-plugins
```

The plugin connects to tools through MCP servers, and its files name each kind of tool with a category placeholder such as `~~email`. The team checks its four categories against the plugin's `CONNECTORS.md`.

**Email.** Two servers are included for `~~email`, Gmail and Microsoft 365, and no other options are listed. The team's mail product is among the included ones.

**Office suite.** Microsoft 365 is the included server for `~~office suite`, so this category matches too. Google Workspace is the alternative listed here.

**Calendar.** The included server for `~~calendar` is Google Calendar. In this category Microsoft 365 is listed as another option rather than as an included server.

**Chat.** Slack is what the plugin includes for `~~chat`. Microsoft Teams, the team's tool, is the other option named.

Two of the four categories therefore match an included server, and two match a listed alternative. The second group is still usable. `CONNECTORS.md` states that plugins are tool-agnostic, describing workflows by category instead of by product. Although `.mcp.json` pre-configures specific MCP servers, any MCP server in a category works, so the team can fill `~~calendar` with Microsoft 365 and `~~chat` with Microsoft Teams.